**I've created `agent` and `environment` objects with the Python SDK. What's the session call if I want tool calls that don't block the agent?**

That feature is async tools, in the Claude Managed Agents beta. Add one argument to the create call:

```python
session = client.beta.sessions.create(
    agent=agent.id,
    environment_id=environment.id,
    async_tools={"type": "enabled"},
)
print(session.id, session.async_tools.type)  # sesn_01... enabled
```

The output is a session ID that begins with `sesn_`, followed by `enabled`. The agent's model must support async tools, and you need the latest SDK version. This example sets no budget. The setting can add runtime and token costs, and neither it nor a budget can be applied afterward, so include any budget in this request. Other SDKs spell the field differently: `asyncTools` in Java and PHP, and `AsyncTools` in C# and Go.